**Q: I set `budget_tokens` to 10000 on Claude Opus 4.5. Does that mean exactly 10,000 tokens of reasoning, and can I rely on it as a hard ceiling?**

No on both counts. In extended thinking, the legacy Claude API mode enabled with `thinking.type: "enabled"`, the value of `budget_tokens` is a target rather than a cap. Claude Opus 4.5, like the other models that support the mode, can finish reasoning far short of that number. The one hard limit in the request is `max_tokens`, so use that parameter when you need a firm bound. To find out what the model really spent on a given call, check `usage.output_tokens_details.thinking_tokens` in the response.